Four values are filled in when Claude words a templated question for CAIS's assistant, CAISey. The fields a first answer left unstated go, in plain words, where `{missing}` stands. A fund's name as given, plus its share class if one came with it, replaces `{fund}`. The start of the window replaces `{since}`, and the subject replaces `{household}`. These are the placeholders defined by `ask-caisey.md` in Anthropic's Claude for Financial Advisors plugin.